The answer file for a pet-supply store's support bot has a column headed "correct reply" and no hint of who produced it. The developer scores Claude API outputs by how closely they match that column.

An eval audit asks where this ground truth, the set of expected answers, came from, and records the result as a tag. There are three possible origins:

- human-written
- human-verified
- a model's outputs, together with which model

The tag changes what a score means. If the expected outputs came from a model, reference-match scoring (grading by similarity to the stored answer) rewards imitating that model, which is different from being right. The developer asks the colleagues who built the file, learns that a model drafted most of the replies and nobody reviewed them, and tags those cases with that model's name.